**Q: I'm writing the command handler for a device that pairs with Claude for Windows or macOS. Apart from file transfer, which commands should I expect from the desktop?**

Four basic commands are defined in the Hardware Buddy BLE Protocol, which the Claude desktop apps speak over Bluetooth LE:

| Command | Effect | Reply |
| --- | --- | --- |
| `{"cmd":"status"}` | asks for device status | a status response |
| `{"cmd":"name","name":"Clawd"}` | sets device display name | `{"ack":"name","ok":true}` |
| `{"cmd":"owner","name":"Felix"}` | sets owner name | `{"ack":"owner","ok":true}` |
| `{"cmd":"unpair"}` | erases stored BLE bonds | `{"ack":"unpair","ok":true}` |

The status response has the shape `{"ack":"status","ok":true,"data":{...}}`, and the desktop uses it to fill the Hardware Buddy window's stats panel. The other three take the short acks shown.